An analytics vendor's hourly job reads only the latest Anthropic access events, yet its status page claims that every historical event was re-checked. The team wants the claim to be accurate.

With the Access Transparency transparency log (beta, read through the Compliance API), a verification run that re-reads only recent events re-checks only those events. Re-checking means confirming an event still has the same log index and the same leaf bytes, its committed representation, as when it was verified. Anthropic's open-source verifier `axt-verify` reads such a window: `run` starts 7 days, by `created_at`, before the newest event the previous run read.

To re-check older events, the team verifies again the copies kept from earlier runs. Each run ends by saving the verified checkpoint, the log's signed summary, and a record of each verified event, so those copies are available later.